**If I route a few turns from Claude Sonnet 5.6 to another model, what happens to its thinking blocks? Should I strip them?**

Leave them in. Thinking blocks, the parts of a response that carry the model's reasoning, transfer from Claude Sonnet 5.6 to exactly one other model: Claude Opus 5.6. When a Claude API request goes to any other model, the API drops the Claude Sonnet 5.6 blocks from that request. This is narrower than Claude Sonnet 5.5, whose blocks carry over to several other models.

Keep sending the full conversation history after the switch, thinking blocks included. If you later route the conversation back to Claude Sonnet 5.6, it can then read the blocks it wrote earlier.